**Why two models show different labels**

While writing an onboarding guide, a corporate trainer opens the model picker in Claude Desktop on third-party (3P). One model's starting thinking level is tagged **Recommended**, and another's is tagged **Default**. A colleague's older laptop shows **Default** on both.

These marks belong to the **Effort** control, where users choose how much thinking Claude puts into each response. Each model starts at Anthropic's recommended level unless the organization configures otherwise, and the control marks that starting level. **Recommended** means Anthropic's recommended level. **Default** means that the organization's `defaultModelEffort` (the default model's starting level) or `maxEffort` (a per-model cap) sets the level. The older laptop is explained by its version: before Claude Desktop 19.28495.1, the mark is always **Default**. The trainer's guide should therefore state which app version its description fits.